**What are the exact names of the mouse and scrolling members in the browser toolset? I'm writing config and don't want to guess.**

For the Claude Messages API browser toolset (`browser_toolset_20260801`), there are twelve in this group:

- Clicks: `left_click`, `right_click`, `middle_click`, `double_click`, `triple_click`
- Dragging and button state: `left_click_drag`, `left_mouse_down`, `left_mouse_up`
- Pointer movement: `mouse_move`, `hover`
- Scrolling: `scroll`, `scroll_to`

These names double as keys in `configs`, the optional object on the toolset's `tools` entry that holds per-member overrides. An override for `hover`, for instance, belongs under `configs.hover`. The object is sparse, so you can leave out any member you don't intend to change and it will keep its defaults.